**Why can't the standard commands find my MCP tunnel Deployment?**

*I installed the Claude Enterprise MCP tunnel stack with Helm under the release name `claude-prod`. The pods exist, yet the commands from Anthropic's MCP tunnel guides don't find the resources.*

Your release name is the cause. When a Helm release name lacks `mcp-tunnel`, the Deployment, Secret, and Job names start with `<release-name>-mcp-tunnel`. For you, that prefix is `claude-prod-mcp-tunnel`, which those commands don't look for.

Keep `mcp-tunnel` inside the release name to avoid this. A name such as `mcp-tunnel-3` qualifies, and you then use it in place of `mcp-tunnel` in each step and command. Don't take the plain name `mcp-tunnel` if an existing install has it, because reusing it can replace the running stack.